The legal operations lead at a manufacturing company keeps agreements in one system, case research in another, files in a third and litigation evidence in a fourth. He wonders whether an AI assistant can reach those tools or whether his team would be copying text between windows.

Claude's legal MCP connectors address this. A connector is a link between Claude and another piece of software, and Anthropic's changelog says more than 20 new ones now link Claude to the software legal teams already rely on. The range runs from contract lifecycle systems and research platforms to document management and e-discovery, which matches the four kinds of tools on his list. His next step is to check whether his particular vendors are among those connectors.